**Do you need to list file paths before asking Claude Code for a change?**

A developer who wants a feature added does not have to hunt down the relevant files first or spell out a procedure. Saying what should be true at the end is enough for a prompt like `add rate limiting to the public API and make sure existing tests still pass`, which names zero paths and lets Claude Code do the searching. The Claude Code prompt library recommends this habit and labels it "Describe the outcome, not the steps."